**Deleting a Code Artifact from the command line**

With a Code Artifact's ID stored in `ARTIFACT_ID` and a compliance API key stored in `ANTHROPIC_COMPLIANCE_API_KEY`, one curl command removes the Artifact and every version irreversibly:

```bash
curl https://api.anthropic.com/v1/compliance/apps/code/artifacts/$ARTIFACT_ID \
    -X DELETE \
    -H 'anthropic-version: 2026-10-21' \
    -H "Authorization: Bearer $ANTHROPIC_COMPLIANCE_API_KEY"
```

The key travels in the `Authorization` header after the word `Bearer`, and `-X DELETE` sets the HTTP method. The endpoint being called is the Claude Compliance API's Delete Code Artifact.